Rerunning the same tests on an unchanged prompt, the developer of a wine-pairing app built on the Claude API got 71 out of 100 on Monday and 76 on Tuesday. Her rewritten prompt had scored 74, and she had been ready to call it a win over Monday's result.

The two unchanged runs revealed the run-to-run spread: how much the score moves when nothing changes. In an eval, a difference between two variants that is smaller than this spread is not meaningful, so 74 against 71 tells her nothing.

A single rep, meaning one trial of each case, is a point estimate with no error bar, and it hides the spread completely. Her eval runner must therefore support multiple reps per case, and every number it reports must carry an interval. The prompts can then be compared against the noise.